# How to Onboard a Teammate Who Has Never Prompted Claude

A new engineer needs both practice and a current reference. Anthropic publishes materials for each purpose, and these steps put them in a workable order.

**Step 1: Bookmark the reference.** "Prompting best practices" is the living reference for Claude prompting and the recommended place to start. It also carries model-specific tuning guidance for Claude's latest models.

**Step 2: List the techniques to learn.** That reference covers all of the prompting techniques, ranging from clarity and examples through XML structuring, role prompting and thinking to prompt chaining. The new engineer can copy these names into a checklist and mark each one after reading about it.

**Step 3: Offer a hands-on route.** Interactive learners can begin with a tutorial instead. Two exist:

- The GitHub prompting tutorial, at `https://github.com/anthropics/prompt-eng-interactive-tutorial`, teaches prompt engineering fundamentals and is full of examples.
- The Google Sheets prompting tutorial presents the prompt engineering tutorial in a lighter-weight form, as an interactive spreadsheet.

Someone who wants many examples would pick the GitHub repository. Someone who wants a lighter start would open the spreadsheet.

**Step 4: Explain the tie-breaking rule.** The GitHub tutorial was written for Claude 3 models. Wherever its advice differs from "Prompting best practices", the engineer follows "Prompting best practices". It helps to say this before the first lesson, so that a tip from the tutorial gets checked against the reference before it reaches a production prompt.